Agents in Claude Managed Agents (beta) are persistent: they are created once and then referenced by ID. A new session therefore names an existing agent and an existing environment by their stored IDs. The recommended way to define those resources is as version-controlled files synced with `ant apply`, and code that must create them should do so in setup and store the IDs. With the IDs in hand, the Anthropic Rust SDK expression that produces the session parameters is this builder chain:

```rust
let params = SessionCreateParams::builder()
    .agent(&agent_id)
    .environment_id(&environment_id)
    .build();
let session = client.beta().sessions().create(params).await?;
```